**Which beta and version values accompany a request for managed agents**

The value `managed-agents-2026-04-01` identifies the Managed Agents beta, and the sample calls that list agents on the Claude API send it in the `anthropic-beta` header. Those same calls put `2026-10-21` in `anthropic-version`. For the endpoint involved, List Agents at `GET /v1/agents`, both headers are formally optional, as is a third header, `anthropic-workspace-id`.

```
anthropic-beta: managed-agents-2026-04-01
anthropic-version: 2026-10-21
```